The Playwright CLI is the tool that the Canopy build plan, in Anthropic's archived riv2025-long-horizon-coding-agent-demo repository, has its agent use for screenshots. The folder is created first, then the capture is taken:

```bash
mkdir -p screenshots/issue-$ISSUE_NUMBER && npx playwright screenshot http://localhost:6174 screenshots/issue-$ISSUE_NUMBER/<name>-<hash>.png
```

Adding `--viewport-size="1280,900"` produces a different viewport, and adding `--full-page` produces a full-page capture. To look at the result, the agent uses the Read tool on the `.png` file.